`anthropic-ratelimit-input-tokens-limit` and `anthropic-ratelimit-output-tokens-limit` are Claude API response headers stating the maximum input tokens and the maximum output tokens allowed within any rate limit period. Each has two companions. `anthropic-ratelimit-input-tokens-remaining` and `anthropic-ratelimit-output-tokens-remaining` give the tokens left before rate limiting, rounded to the nearest thousand. `anthropic-ratelimit-input-tokens-reset` and `anthropic-ratelimit-output-tokens-reset` give the RFC 3339 time at which the matching limit is fully replenished.